**Q: `readFile()` came back with `lossy: true`. What does that mean, and what should I do about it?**

In the TypeScript Agent SDK, `lossy: true` on the `SDKControlReadFileResponse` tells you that the bytes read weren't all valid UTF-8. Read the file a second time with `encoding: 'base64'`. The `contents` field then holds base64 data, and the response's `encoding` field is `'base64'`.

This flag is separate from `truncated`, which means the file exceeded the `maxBytes` cap and was cut there. The `lossy` field requires Claude Code v2.1.317 or later.